# Checklist: moving a lazy-authentication MCP server to a real issuer

The example TypeScript Express server for lazy authentication in Claude connectors (public tools work anonymously, protected tools trigger OAuth) plays the part of its own authorization server. Before a server based on it goes to real users, work through these changes.

**1. Repoint the protected resource metadata.** This RFC 9728 document tells Claude who issues tokens. The example returns:

```ts
{
  resource: `${BASE_URL}/mcp`,
  authorization_servers: [BASE_URL],
  bearer_methods_supported: ["header"],
}
```

Put your real issuer in `authorization_servers`. Confirm that `resource` is the same MCP URL that users add in Claude.

**2. Remove the stubs.** The example's `/authorize` and `/token` handlers are placeholders. Delete them as soon as the real issuer is listed.

**3. Inspect the issuer's RFC 8414 metadata.** For registration-free onboarding of Claude clients, it must still contain `client_id_metadata_document_supported: true`. That flag advertises Client ID Metadata Documents (CIMD), in which Claude's `client_id` is an HTTPS URL the issuer fetches.

**4. Test the issuer's token endpoint.** With `token_endpoint_auth_method: "none"`, Claude's CIMD client is a public client. It sends no client secret, so PKCE-only requests must succeed. If the issuer's metadata lists `private_key_jwt`, Claude can present a second, confidential metadata document instead.

**5. Replace the token check.** The example's `isTokenValid()` is also a stub. The real version must refuse tokens issued for another service and return `false` for each token that fails. An exception thrown there makes the example respond `500`, even to public tool calls, and Claude begins sign-in on a `401`, never on a `500`.